Whether a `${VAR}` reference in the `url` or `headers` of a remote MCP server gets its real value in Claude Code depends on the variable's name. An ordinary name like `API_KEY` expands normally. Three kinds of credential are read as empty instead: those belonging to Claude Code itself, those of your cloud provider, and other credentials present in the environment. The first kind includes `ANTHROPIC_API_KEY` and `ANTHROPIC_AUTH_TOKEN`, the second includes `AWS_BEARER_TOKEN_BEDROCK`, and the third includes `HTTPS_PROXY` and `NPM_TOKEN`.